Forty franchise locations, forty Claude workspaces: a tutoring-center chain gives each branch its own homework helper. The developer who maintains them dreads clicking through a web interface forty times to point safety data at the company's Amazon S3 bucket.

The Admin API suits this job. For customer-owned storage, the Enterprise Frontier Safeguards beta feature that keeps a workspace's Sealed Safety Data in your own bucket, the Admin API can register an Amazon S3 bucket, check it, and attach it. That makes it useful when you want a scripted setup or have many workspaces to manage.

The automation can't be fully hands-off, though. Most steps work through the API, but the setup file still comes from the Claude Console, where an Organization Admin gets it. The developer should plan that manual step alongside the script.